**Q: I handle both payroll and stock for our small store. What do I need to hook up in Anthropic's Small Business plugin for those two jobs?**

For payroll, the `payroll-prep` skill needs Gusto or QuickBooks Payroll for its connected path. It can optionally use a ledger (an accounting connector) that has a write path, which serves for posting the journal. With nothing connected, you upload a timesheet and the skill turns it into a validated run sheet.

For stock, `inventory-planner` needs Shopify or Square for its connected path, with Calendar, NetSuite and QuickBooks as optional additions. Without a connector, it works from a sales and stock CSV.